A product manager tries the team's research agent in the morning and asks several follow-up questions, all answered in context. She returns much later with the same conversation ID, and the agent remembers nothing.

This is the documented behavior of the Kubernetes tier of the Claude Agent SDK hosting cookbook. Each session has its own pod, and transcripts are written to `/data` on that pod's ephemeral filesystem. While the pod is alive, within the idle-timeout window, follow-up messages resume the conversation exactly as in Tier 1 (local Docker) and Tier 2 (Modal). After the pod is reaped, `/data` is gone, and the next message on that `session_id` gets a fresh pod with no history.

The cookbook calls this fine for a demo: "sessions outlive the curl, not the cluster." For production, it says durable storage that survives pod recycle is needed.